**The Windows MSIX installer and copying Claude Desktop on third-party (3P) data**

The MSIX installer on Windows adds a check before an administrator copies a user's data to a new device. Contact your Anthropic representative first if at least one of two conditions is true. One is that either device, or both, has a Windows build below 22000, such as Windows 10. The other is that this folder on the old device contains `Local\Claude-3p` or `Roaming\Claude-3p`:

```
C:\Users\<user>\AppData\Local\Packages\Claude_pzs8sxrjxfjjc\LocalCache
```